**On-demand loading in the clinical-trial-protocol skill**

The clinical-trial-protocol skill in Anthropic's anthropics/healthcare repository splits its workflow into subskills, which are markdown instruction files with one file per step. It tells Claude to load them on demand. When a step is ready to execute, and not before, Claude is to read that step's file and execute all instructions within it. The wording is explicit: "Do NOT read subskill files in advance. Only read them at the moment of execution."